**Q: I'm new to the privacy-legal plugin. How does its DSAR skill know where our company keeps user data or how fast we have to answer?**

It reads your team's configuration. The dsar-response skill, part of the Privacy Counsel Plugin in anthropics/claude-for-legal, tells Claude to load `~/.claude/plugins/config/claude-for-legal/privacy-legal/CLAUDE.md` and look under the `## DSAR process` heading. Four things are kept there: the systems list (every place user data lives), the identity verification method, the response SLA, and who handles routine requests versus who gets escalated.

The systems list needs to be kept current. If it is empty or stale, the skill tells Claude to flag that, because a complete Data Subject Access Request (DSAR) response can't be done without knowing where to look.